# Worked example: from a newly added plugin to its `ui://` resource

A dashboard built on the TypeScript Agent SDK adds a reports plugin to a running session. The plugin ships an MCP server, and one of that server's tools declares a `ui.resourceUri` in its `_meta`. The dashboard wants to show that resource.

First, the dashboard passes the plugin folder to `reloadPlugins()` in `addPlugins`, an option that needs Agent SDK v0.3.301 or later and Claude Code v2.1.301 or later. An added plugin's MCP servers connect along with it, unless the folder's entry sets `skipMcpDiscovery`. The dashboard leaves that field unset, because `readMcpResource()` rejects for a server that isn't connected.

Next, it checks the init message's `capabilities` for `mcp_read_resource_v1`, the sign that `readMcpResource()` is available. The method itself requires TypeScript Agent SDK v0.3.280 or later.

Then it calls `mcpServerStatus()` and copies the server's name as reported there. That name and the tool's `ui://` URI are what `readMcpResource()` expects. An `https://` URI would be rejected, as would any scheme other than `ui://`. The call would also reject if the target were an SDK MCP server hosted by the dashboard itself.

The result is an `SDKControlMcpReadResourceResponse`, which carries the server's `resources/read` output. Its `contents` array has entries with a `uri` and optional `mimeType`, `text`, `blob` and `_meta` fields. Since the contents are untrusted HTML from a third party, the dashboard renders them inside a sandbox.